More than 30 merged changes a week was the average at Firecrawl as of November 5, counting pull requests that Claude had opened since late June 2026. The totals were 773 opened and 620 reviewed and merged by the team, a rate of about 80%. October by itself accounted for 310 opened and 252 merged. These figures come from Anthropic's case study, and all of the pull requests came through Claude Tag, Anthropic's agent for team channels, which Firecrawl uses in Slack.